Financial modeling sub-agents and compliance checks appear in a more elaborate take on the executive-support agent built in the Chief of Staff breakout of anthropics/agent-sdk-workshop. Participants who have completed the workshop and want further study are pointed to it. That version lives in a different repository, anthropics/claude-cookbooks, under the path `claude_agent_sdk/chief_of_staff_agent`, and goes by the name `chief_of_staff_agent`.